# Worked Example: Shrinking a Screenshot Agent's Context

A team runs a browsing agent on the Claude API with preserved thinking, a feature under which a replayed `thinking` block holds up only while the earlier conversation is unchanged. Context grows quickly, so the harness performs three cleanups on every request. It cuts old tool outputs to a few lines, replaces old screenshots with a placeholder, and discards some thinking blocks from the middle of the history.

**Cleanup 1** yields `tool_results_rewritten` (kind `blocks_modified`). The team moves the length limit into the tool wrapper, so outputs are bounded before they are first sent. For later removal they enable server-side context editing with `clear_tool_uses_20250919` and the beta `context-management-2025-06-27`. They drop the client prune, which would be acceptable only at a declared boundary and as a pure function of the growing history.

**Cleanup 2** yields `media_stripped` (kind `blocks_removed` or `blocks_modified`). Screenshots are now downscaled on ingestion and returned within the screenshot tool's `tool_result`, where context editing is able to clear them. Users also paste images into their own turns, and the team cannot avoid a cap there. They strip deterministically to somewhat below the cap, leaving headroom, and treat each crossing as a known edit.

**Cleanup 3** fails the chain check with `kind=predecessor_missing; pattern=not_applicable`. Replayed thinking has to be a contiguous window of the original, trimmed from either end and never re-ordered (`predecessor_reordered`). The team makes its strip deterministic and records it.

One earlier test, in which several edits happened at once, had reported pattern `unknown` with kind `blocks_removed`. That word covers simultaneous edits and shortenings the API cannot name more precisely, and it calls for the truncation or compaction fix.